**The `BetaPlugin` object returned by Update Plugin**

`BetaPlugin` is the object that Update Plugin (`POST /v1/organizations/plugins/{plugin_id}`, Claude Enterprise Plugins API) returns with HTTP 200 on success. Its `type` is `plugin`. Its fields include `served_version_id`, `served_version_pinned`, `latest_version_id`, `content_scan`, `components`, `owner` and `marketplace_id`. An excerpt of a response:

```json
{
  "latest_version_id": "pluginver_01KaZmQpRsTuVwXyZ2b4c6d8",
  "owner": {"type": "organization"},
  "served_version_id": "pluginver_01K9wPcHd4Rm2Tx8Vq6Ln3Sb",
  "served_version_pinned": true,
  "type": "plugin"
}
```